Once a raw schema exists as a `JsonOutputFormat.Schema` in the Claude Java SDK, it has to be placed on the request before structured outputs can make Claude's response follow it. The request is assembled with `MessageCreateParams.builder()` and sent through `client.messages().create(createParams)`. Two wrappers connect the schema to those parameters: `JsonOutputFormat.builder().schema(schema).build()` on the inside, and around it the `OutputConfig` that `.outputConfig(...)` receives.

```java
JsonOutputFormat format = JsonOutputFormat.builder().schema(schema).build();
OutputConfig outputConfig = OutputConfig.builder().format(format).build();

MessageCreateParams createParams = MessageCreateParams.builder()
    .model(Model.CLAUDE_OPUS_5_6)
    .maxTokens(1024)
    .outputConfig(outputConfig)
    .addUserMessage("Extract the email: John Smith (john@example.com)")
    .build();

client.messages().create(createParams);
```